**Q: I'm new to this. I've capped spending on sessions I create by hand, but how do I do that for sessions a deployment starts for me?**

Put the budget on the deployment. A Claude Managed Agents (beta) deployment accepts the same `budget` object that a session does, both when you create the deployment and when you update it:

```json
{
  "budget": {
    "type": "limit",
    "max_list_cost": { "amount": "2000", "currency": "USD" }
  }
}
```

Here `type` is always `"limit"`, and `max_list_cost` is the cap on spend priced at public list rates. Watch the units: `amount` is a string holding a whole number of US cents, so `"2000"` means $20. The deployment applies this cap to each session it starts.